The pre-join stage is the first step of the bot flow in the Zoom plugin's Meeting SDK Bot (Linux) guide. In it, the bot calls the Zoom REST API for two things: the meeting schedule (number, password and start time) and a user's OBF token, which lets the bot join "on behalf of" that user. The guide's automatic join-and-recording flow accepts either of two token types:

```text
zoom-rest-api
  -> get meeting metadata
  -> get OBF or ZAK token
```